**A SOCKS proxy that never sees session traffic**

Ingrid's research lab points its workstations at a SOCKS proxy. After installing Claude Desktop on 3P (third-party), she sees no inference requests in that proxy's logs.

The requests come from the agent, the Claude Code engine that the app runs for every session in the Claude and Code tabs. Claude Desktop on 3P hands only `http://` and `https://` proxies to the agent. If the operating system or a PAC (proxy auto-configuration) script answers with a SOCKS proxy, the app skips it. The agent then connects directly, or through the last `http://` or `https://` proxy named for the inference endpoint since Claude Desktop started.

This limit holds regardless of how the proxy is chosen. To route the agent's traffic through a proxy, Ingrid needs the answer for the inference endpoint to be an `http://` or `https://` proxy.